**Glossary: five terms for keeping a Claude agent's user informed**

These terms describe a beta pattern on the Claude API for agents that run long chains of tool calls while a person waits.

**Progress update.** A `thinking` block that contains text, in a response to a request with `thinking={"type": "adaptive", "display": "updates"}` and the beta header `thinking-display-updates-2026-08-18`. With that setting, any thinking block that has text in it is an update that can be shown to the user.

**Silent step.** One response in the tool-calling loop that gave the user nothing to read: no text and no progress update. Detecting one depends on the `display` value. Under `"omitted"`, every `thinking` block arrives empty, so a tally of silent steps would be wrong. Use `"updates"` when counting.

**Turn-scoped system message.** An entry in `messages` whose instruction holds until the next user message and no longer. It has the role `system` and a `clear_at` field:

```python
{
    "role": "system",
    "content": "The user hasn't heard from you in a while: say in a few words what you're doing, then continue.",
    "clear_at": "next_user_message",
}
```

In the Python SDK, a call to `client.beta.messages.create` enables it by listing `mid-conversation-system-clear-at-2026-08-21` in `betas`.

**Conditional reminder.** A turn-scoped system message that the application sends only after several silent steps in a row. The application keeps a count of consecutive silent steps and adds the message when the count reaches a threshold. Sending it this way means the reminder shows up when the user actually lacks a sign of progress, instead of on each step.

**System prompt fallback.** The substitute for conditional reminders wherever turn-scoped system messages aren't offered. The system prompt itself asks Claude to give regular updates.